# The life cycle of a versioned prompt in Managed Agents

A prompt kept in a codebase changes through a pull request, a CI run and a deployment. Managed Agents holds the prompt server-side as a versioned resource instead, which lets a team test and promote prompts on a schedule independent of application code. A change reaches callers through an update run or through a new version number in config. The mechanics are create, update, pin and re-pin, shown here with the Anthropic Python SDK (`anthropic>=2.0.0`):

```python
agent = client.beta.agents.create(
    name="ticket-triage", model=MODEL, system=V1_SYSTEM
)  # version 1
AGENT_ID = agent.id

agent = client.beta.agents.update(
    AGENT_ID, version=agent.version, system=V2_SYSTEM
)  # version 2, same id

session = client.beta.sessions.create(
    agent={"type": "agent", "id": AGENT_ID, "version": 1},
    environment_id=ENV_ID,
)  # pinned to version 1
```

`V1_SYSTEM` and `V2_SYSTEM` are the two system prompts, and `ENV_ID` identifies the environment, the container template the agent runs in. Re-pinning means passing a different number in `version`.

Pinning makes controlled comparisons possible. The Claude Cookbook prompt versioning tutorial, published April 7, 2026, sent one labelled set of support tickets through sessions pinned to version 1 and then to version 2. It tallied correct routings for each team and marked a team as regressed when its version 2 count was lower than its version 1 count.

Versions accumulate under one agent ID, and a single call returns all of them:

```python
client.beta.agents.versions.list(AGENT_ID)
```

When an agent and its environment are no longer needed, each has its own archive call:

```python
client.beta.agents.archive(AGENT_ID)
client.beta.environments.archive(ENV_ID)
```